A language-tutoring platform routes lessons to several Claude models and wants schools to pay for their own usage. Its developer needs to confirm that every model in the router qualifies.

Linked billing, in beta on the Claude API, lets customers pay through their own Claude organization. It supports these models:

- Fable: `claude-fable-5-2`, `claude-fable-5-1`, `claude-fable-5`
- Mythos: `claude-mythos-5-2`, `claude-mythos-5-1`, `claude-mythos-5`, `claude-mythos-preview`
- Opus: `claude-opus-5-6`, `claude-opus-5-5`, `claude-opus-5`, `claude-opus-4-8`, `claude-opus-4-7`, `claude-opus-4-6`, `claude-opus-4-5-20251101`
- Sonnet: `claude-sonnet-5-6`, `claude-sonnet-5-5`, `claude-sonnet-5`, `claude-sonnet-4-6`
- Haiku: `claude-haiku-5-5`, `claude-haiku-4-5-20251001`

The developer compares the router's model IDs with these 20. A setup that sends quick drills to `claude-haiku-5-5` and essay feedback to `claude-opus-4-8` is covered on both routes.